Marta runs a nightly issue-triage script built on the Claude Agent SDK. Her GitHub server is defined in the project's `.mcp.json`, and she passes no servers in code. On some nights the first turn begins before the GitHub tools are ready.

She can turn it into a named server. An MCP (Model Context Protocol) server counts as named when any of its tools appears in `allowedTools` or in a `permissions.allow` rule in the `settings` option. One tool such as `mcp__github__list_issues` is enough, and so is the wildcard:

```typescript
allowedTools: ["mcp__github__*"]
```

In a setup like hers, with tool search on, the first turn waits up to 2 seconds for a named server from a settings file or plugin. Unnamed servers get no wait unless they set `alwaysLoad: true`. Marta needs Claude Code v2.1.284 or later, because naming a server had no effect on the first-turn wait before that version.